Adaeze, a deputy general counsel, wants to try a vendor contract review before configuring anything, and she asks what assumptions it will rest on. Saying "provisional" to the vendor-ai-review skill, in the ai-governance-legal plugin from Anthropic's claude-for-legal repository, runs the review normally on generic defaults: middle risk appetite, lawyer role, US jurisdiction and no playbook. Without configured positions to match against, Claude is told to flag all common vendor-AI risks from first principles. The reviewer note and every finding block carry the tag `[PROVISIONAL]`. At the end, Claude appends a message explaining that this was a generic run against default assumptions and recommending `/ai-governance-legal:cold-start-interview` for output calibrated to the team's vendor governance positions, jurisdiction and risk appetite.